**Putting `config/` edits into effect on a Docker Compose tunnel host**

Files in `config/` have been edited on a host running a Claude Enterprise MCP tunnel with Docker Compose. A proxy-only restart looks like the quick route, but it can cut calls that are open. The safe sequence stops the tunnel client, recreates it along with the proxy, pauses five seconds and prints the proxy's log, all from the install's deployment directory:

```bash
docker compose stop tunnel-client &&
  docker compose up -d --force-recreate mcp-proxy tunnel-client &&
  sleep 5 && docker compose logs mcp-proxy
```